# Review briefing: inputs to plugin-dev's example settings command

This briefing covers how create-settings-command.md, an example slash command in the plugin-dev toolkit for Claude Code plugins, takes in user input before writing a settings file.

**Tools declared.** The command's frontmatter (the YAML header of the markdown file) sets `description: "Create plugin settings file with user preferences"` and `allowed-tools: ["Write", "AskUserQuestion"]`. AskUserQuestion is the input side, gathering preferences. Write is the output side, creating the file.

**Shape of the questions.** AskUserQuestion receives a JSON object whose `questions` key holds an array. Shortened to one question and one option, the structure is:

```json
{
  "questions": [
    {
      "question": "Validation mode?",
      "header": "Mode",
      "multiSelect": false,
      "options": [
        {
          "label": "Lenient",
          "description": "Minimal validation only"
        }
      ]
    }
  ]
}
```

Four keys appear on each question: `question` for the prompt text, `header`, `multiSelect` (false here, meaning a single choice) and `options`. Entries in `options` pair a `label` with a `description`.

**Checks required before writing.** According to the command's implementation notes, user input should always be validated before the settings file is written. Four checks are named:

1. The mode must be valid.
2. Numeric fields must be numbers.
3. Paths must be free of traversal attempts.
4. Any free-text fields are to be sanitized.

These checks fall between the two declared tools: after AskUserQuestion returns and before Write is used.